**Q: When should my app connect audio while joining a session with the Zoom Video SDK for Windows?**

Connect it after the join, not during it. The `video-sdk/windows` skill in the partner-built Zoom plugin for Claude splits audio connection timing into two steps. During join, turn the audio connect option off:

```cpp
audioOption.connect = false
```

Then call `startAudio()` inside the `onSessionJoin` callback. The skill lists this timing among its critical discoveries about the SDK and points to the Production Guidelines, the production quality review part of `examples/dotnet-winforms/README.md`, for more detail.